# Code review: registering a tool by mutating the `tools` list in a cached Claude session

This Python helper for the Claude Messages API lets a plugin add a tool while a conversation with thinking is under way:

```python
def register_and_continue(client, model, system, tools, messages, new_tool):
    tools.append(new_tool)
    return client.messages.create(
        model=model,
        max_tokens=1024,
        cache_control={"type": "ephemeral"},
        system=system,
        tools=tools,
        messages=messages,
    )
```

**Finding 1: the whole cache is lost.** The top-level `cache_control` field turns on automatic prompt caching, which reuses a stored prefix only when it matches exactly. Tool definitions come first in that prefix, so changing `tools` invalidates the tool, system and message caches at once.

**Finding 2: the call can fail.** Here `messages` includes thinking blocks from earlier assistant turns. On models with preserved thinking, a request that sends thinking blocks back can receive a 400 error after the tools have been edited. Editing the system prompt or an earlier message carries the same risk.

**Requested change.** Freeze `tools` and `system` at the values sent in the first request. Introduce the plugin's tool by appending a mid-conversation system message, an entry in `messages` with `{"role": "system"}`, and put the definition in a `tool_addition` block inside it. The same block is the way to replace the definition of a tool that already exists.

**Conditions to check before merging.** The value passed as `model` must be a model that supports mid-conversation system messages. The request must send the `inline-tools-2026-09-15` beta header, and the platform in use must accept it. Some `tool_addition` cases still cause a cache miss, so the helper should not assume a hit on every call.